A test-writing agent that sits on a roster by ID keeps its as-created configuration in every Claude Managed Agents (beta) multiagent session, including a session that was started with overridden settings. Those settings stop at the lead agent (the coordinator) and at the copies it makes of itself, known as `self` copies. They do not propagate to stored agents on the roster, the coordinator's list of agents available for delegation. The session-creation option with this scope is `agent_with_overrides`.